Genspark's original architecture was a directed graph of predefined workflow nodes. It took the company to millions of users, but it hit a ceiling. "It was too rigid," CTO Kay Zhu said in Anthropic's Genspark customer story. "It often broke on edge cases." Simple questions were sent through too many steps, while hard questions hit walls that the workflow did not know how to route around.